**Letting sandboxed Claude Code commands reach a Git host and package registry**

For commands in Claude Code's sandbox to reach an organization's Git host and package registry under the HIPAA settings example, both hosts must take the place of the shipped placeholders. An internal Git host or registry needs a second entry, in `NO_PROXY` and `no_proxy`, or its requests get forwarded by the sandbox to the corporate proxy. The list where the placeholder hosts are swapped out is `sandbox.network.allowedDomains`.